**Q: Upgraded anthropic-sdk-go and now `delivery_health.last_error` is gone from beta telemetry destinations. Where did it go?**

It moved one level down. Version 2.24.0 of the Anthropic Go SDK (2026-12-16) added telemetry destinations outside beta and removed the deprecated fields from the beta resource. From that release, the beta telemetry destinations resource stopped sending a beta value by default and took the same fields as the generally available API.

Make two updates:

- Read `last_error`, `last_error_at` and `last_success_at` under `delivery_health.traces` instead of directly under `delivery_health`.
- When you delete a telemetry destination, read `telemetry_destination_id` from the response, because the API returns it instead of `id`.